**Q: I've heard that the Intuition Pumps guide in the Bio-Research plugin boils most lab science down to three steps: perturb something, measure it, analyze the data. Is that right?**

Yes. The Intuition Pumps reference, part of the scientific-problem-selection skill in the Bio-Research plugin of Anthropic's knowledge-work-plugins repository, is built on the framework that most biological and chemical science projects involve "perturbing a system, measuring it, and analyzing the data". Note the scope of the claim: it says most projects, and it speaks of biology and chemistry. Starting from that framework, the reference guides scientists through structured ideation with prompts that it calls intuition pumps.